Several CRM opportunities sharing the same creation second point to a bulk import or a migration. For such records, the fact that the opportunity appeared after a rep's action says little, so that timing counts only as weak evidence. Spotting this requires comparing created timestamps, which Claude is instructed to do by roi-attribution, the Common Room plugin skill that links rep activity to Salesforce pipeline and closed-won outcomes. The same instruction has Claude list zero-dollar and blank amounts apart from the rest.